Having edited the wording that asks Claude to describe each chunk, a graduate student reruns his notebook and sees "Loading vector database from disk." with no new descriptions. He is using `ContextualVectorDB`, the Python class in the Claude Cookbook guide "Enhancing RAG with Contextual Retrieval" (September 13, 2024), and its `load_data` method checks for earlier work first:

```python
if self.embeddings and self.metadata:
    print("Vector database is already loaded. Skipping data loading.")
    return
if os.path.exists(self.db_path):
    print("Loading vector database from disk.")
    self.load_db()
    return
```

`self.db_path` is `./data/{name}/contextual_vector_db.pkl`, built from the constructor's `name`. Only when nothing is in memory and no such file exists does the method contextualize all chunks, embed them and save the database. Ordinary reruns therefore skip the Claude calls. To test his new wording, he needs a fresh instance whose path has no saved file, such as one with a different `name`.